"I tag every chat I open, so why am I in the uncoded bucket?" a property manager complained. While looking into it, the developer of the real estate company's expense viewer also spotted a cost code beginning with `anthropic:unknown` that nobody had created.

Both findings are normal in Usage and Cost Analytics API reports with chat and session tags, the beta reports for eligible Claude Enterprise organizations that count tagged chats and sessions along with claude.ai projects. Some cost has no tag value even for a member who tags all their work, so the manager's appearance there doesn't prove a missed tag. A value that starts with `anthropic:unknown` isn't one of the tag's values.

The viewer can handle both: show the no-value cost as its own line, and test for the `anthropic:unknown` prefix so that such values stay out of the list of real cost codes.